**`replayed: true` is a display signal**

`replayed: true` marks certain stream deltas, the incremental pieces of a content block, in Resumable Messages, a Claude Platform beta. It guides rendering only. When the user has already seen that output, skip the delta in the display so the same output doesn't appear twice. Block assembly ignores the marker: build each block from all of its deltas, including the replayed ones.